**Q: I'm new to the browser toolset in Claude's Messages API. Am I right that Claude can locate something on a page just by describing it in words, like "the search bar"?**

Yes. That is the job of the `find` action. Its input, `BrowserFindInput`, has a `query` string holding a natural-language description of the element or elements wanted, such as "search bar" or "add to cart button". It also accepts an optional `tab_id`.

```json
{"query": "add to cart button"}
```

The result lists up to 20 matching elements, each with an element reference. A reference is a string such as `"ref_7"` that identifies an element on the page, and later actions such as `left_click` or `scroll_to` can use it as their target.